**Q: Python deps for the anthropics/healthcare clinical-trial-protocol skill?**

A: There are two packages, and the skill lists them as required for Step 2 of its workflow. Install them with:

```bash
pip install -r requirements.txt
```

The dependencies are scipy >= 1.11.0, used for statistical calculations, and numpy >= 1.24.0, used for numerical operations. Their stated purpose is accurate statistical sample size calculations for clinical protocols. The skill is Anthropic's workflow for generating clinical trial protocols for medical devices or drugs, and Step 2 is part of its Full Protocol mode, which covers Steps 0-5. The Research Only mode runs only Steps 0 and 1.